**Continuing a turn that changed models and then paused**

A Claude API turn is refused, moves to the fallback model, and later pauses. To continue, the client sends the original `model` and `fallbacks` values unchanged, and the fallback model carries on because it is the one that paused. Should this continuation be refused, no further fallback happens. The client begins the turn anew, although a turn that paused at `pause_turn` may be retryable on another model. These rules cover resuming requests that pair server-side fallback with Resumable Messages (beta).